A parser for an organization's enforced settings has to know whether `value` is a flag, a list of strings, or something else before it reads it. Compare two rows:

```json
[
  {"name": "content_redaction_enabled", "type": "boolean", "value": true},
  {"name": "ip_allowlist_ip_ranges", "type": "string_list", "value": ["10.0.0.0/8", "203.0.113.0/24"]}
]
```

A third row, `data_retention_periods`, holds an object such as `{"chat": {"type": "fixed", "timescale": "day", "duration": 90}}`. In the effective organization settings response of Anthropic's Compliance API, the field to branch on is each row's `type`: `data_retention`, `provisioning_mode`, `string_list`, `integer`, or `boolean`.